# Three Review Habits for Claude Enterprise Spend Caps

A spend cap on Claude Enterprise sets a ceiling, but a ceiling alone does not manage spend. Three habits do that work, and each responds to a different signal.

**The single request.** Suppose a group asks for a higher cap. The admin's first move is to look at the usage behind the request. Approval follows only after confirming that the additional spend is justified and is not a symptom, so an increase is never an automatic yes.

**The repeated request.** If the same group's cap is raised again and again, the pattern has two possible readings. One is that usage is growing. The other is that the cap started out below what members actually need. A cap set that low stops real work without lowering the underlying spend. The review exists to tell these cases apart: when usage is the symptom, the admin adjusts the settings that move spend, such as the default model, and when the cap is the problem, the admin re-bases the cap.

**The scheduled review.** Caps should also be examined on a cadence, without waiting for anyone to ask. This pass looks in both directions, at the members and groups reaching their caps and at those underutilizing theirs. Seeing the first set early allows an admin to pre-empt requests instead of reacting to them. Seeing both sets together supports adjustments that balance spend better across the organization.